# Worked example: following a Managed Agents session through its cap

A Claude Managed Agents session (beta, header `managed-agents-2026-04-01`) is created with a budget whose `max_list_cost` amount is `"50"`, or 50 US cents. The budget limits list cost, which is what the session consumes priced at public list rates. A client watches the session stream.

**The cap is crossed.** A model request admitted below the cap finishes above it. The stream then shows `session.thread_status_idle` as the thread pauses, followed by `session.usage`, followed by `session.status_idle` with `stop_reason` `budget_reached`. The position of the usage event is dependable: a session emits one directly before going idle for any stop reason, the budget included.

**The client reads the snapshot.** `session.usage` reports cumulative numbers: token totals, `list_cost`, `active_seconds`, `server_tool_use` request counts and, because this session has one, its `budget`. A client that missed the stream can find the same event in the events list.

**The total is 53 cents.** On the session object, `usage.list_cost` stands past the 50-cent cap, since the crossing request ran to completion before the pause. Next to it, `usage.active_seconds` gives the running time behind the runtime charge. With concurrent threads, overlapping activity would be counted once.

**A follow-up prompt fails.** The client sends `user.message` and receives a 400 error listing what is allowed at the cap: `user.tool_confirmation`, `user.tool_result`, `user.custom_tool_result` and `user.interrupt`.

**Settling differs from resuming.** Had a custom tool call been outstanding, a `user.custom_tool_result` would have been accepted and stored. No model request would follow, and the session would stay paused until a session update changes or removes the budget.